**Q: What does `defer_loading` actually do in the Claude API, and is it set the same way on every kind of tool?**

It leaves a tool out of the initial system prompt. The tool is then loaded on demand when tool search returns a `tool_reference` for it.

Where you set it varies. On most tools it is a property of the tool definition. On the computer use and browser use toolsets (`computer_toolset_20260801`, `browser_toolset_20260801`) you set it per member inside `configs`, never on the entry, and every enabled member needs the same value. For `mcp_toolset`, deferral is handled through the MCP toolset configuration. The wait tool doesn't support it and returns a 400 error.

A tool with `defer_loading: true` can't also carry `cache_control`.